Built-in tools plus GitHub tools, minus web search and web fetch: a review agent in Claude Managed Agents (beta) can have that combination. List two toolsets on the agent, one built-in and one for the GitHub MCP server, and disable the two web tools on the built-in entry. The Python SDK call below does so through `configs` on `agent_toolset_20260401`:

```python
agent = client.beta.agents.create(
    name="Code Reviewer",
    model="claude-opus-5-6",
    system="You are a code review assistant with access to GitHub.",
    mcp_servers=[{"type": "url", "name": "github", "url": "https://api.githubcopilot.com/mcp/"}],
    tools=[
        {"type": "agent_toolset_20260401",
         "configs": [{"name": "web_search", "enabled": False},
                     {"name": "web_fetch", "enabled": False}]},
        {"type": "mcp_toolset", "mcp_server_name": "github"},
    ],
)
```